**Writing settings that both shells can use**

Nadia writes a startup hook for a QA team whose Claude Code sessions run both Bash and PowerShell commands. She needs its variables to arrive in both.

Her hook writes to `CLAUDE_ENV_FILE`, the file that persists variables for later commands. In Claude Code v2.1.296 or later, those variables are copied to PowerShell only if every line is blank, a `#` comment, or one assignment at the start of the line, written `export NAME=value`, `declare -x NAME=value`, or `NAME=value`.

The value must be one Bash would use exactly as written. It can mix:

- unquoted text of letters, digits, and `_ @ % + = : , . / -`
- single-quoted text
- double-quoted text with any `$`, backtick, or `"` backslash-escaped

```bash
export DEBUG_LOG=true
TEAM='QA west'
declare -x FEE="\$5"
```

Sandboxed PowerShell commands get nothing, and on Windows, values containing `/` or `\` are not passed.